# Decision guide: specialist, advisor, or both in Claude Managed Agents

Claude Managed Agents (beta header `managed-agents-2026-04-01`) gives a coordinator agent two kinds of help. A specialist is another agent that the coordinator spawns on a child thread to do delegated work. An advisor is a more capable model that reads the conversation so far and returns guidance mid-turn.

**Must you pick one?** No. The advisor entry, `{"type": "advisor", "model": ...}`, sits in the `multiagent.agents` array beside ordinary roster members. A single session can hand research to specialists and ask a stronger model for judgment.

**Where does the hard decision happen?** An advisor fits when the decision is made on the primary thread, such as a coordinator weighing conflicting reports. It does not fit a decision made inside a specialist's work, because only the primary thread consults, and spawned specialists run with no advisor.

**Is the coordinator often at its child-thread limit?** That is no obstacle. The concurrency bound on child threads does not count advisor threads, so a coordinator at the limit can still consult.

**Do you need better output, or do you need to read the advice?** For better output, redaction is not a concern. When Anthropic's policy withholds an advisor model's output from the developer, the working model still receives the whole advice and acts on it. Only your view changes. If your plan depends on reading each consultation, account for the possibility that the text is withheld.

**Do you want the stronger model's reasoning?** An advisor will not provide it. Readable or redacted, a consultation delivers final text only and never the reasoning behind it.